**Honest beginner question: why would anyone care how many minutes pass before a ticket gets an owner, as long as Claude picks the right team?**

Because that wait tends to affect the rest of the customer's experience. The metric is called time-to-assignment, and it measures how quickly a ticket is assigned after it is submitted. Shorter assignment times generally lead to quicker resolutions and higher customer satisfaction. For a reference point, best-in-class systems often average under 5 minutes. Many teams set the bar higher and aim for near-instantaneous routing, which LLM implementations make possible. When you evaluate a Claude ticket router, track time-to-assignment next to routing accuracy rather than accuracy alone.